No Cows is a plugin listed in the Claude plugin marketplace on claude.com. Its job is to bring the no-cows board into Claude, and it does so through the no-cows MCP connector. The listing sums the plugin up with the phrase "The no-cows board in Claude" and goes on to name what it covers, from cards and goals to board management.